**Exit code `5` of the MCP Inspector CLI**

Exit code `5` means the MCP server said no. The `code` in the stderr envelope is `tool_is_error` when `tools/call` returned `isError: true`, `tool_not_found` when the tool wasn't found, and `server_error` when the server answered with a JSON-RPC error, such as an unknown prompt or a method it lacks. A call that returns `isError: true` still prints its payload, yet the non-zero exit stops an `&&` chain:

```bash
mcp-inspector --cli node build/index.js --method tools/call --tool-name search \
  --tool-arg query=mcp && echo "call succeeded"
```